# Comparison: A Claude Security Scan in a Session and in GitHub Actions

The Claude Security plugin for Claude Code can run in a developer's own session or through the Claude Security GitHub Action. The two treat isolation and repository configuration differently.

| | In a Claude Code session | In the GitHub Action |
| --- | --- | --- |
| Isolation | The plugin adds none and runs under your permissions | A sandbox with no network, no `sudo` and without the job's token |
| Repository settings and hooks | Apply as in any other session | Not loaded, and neither are skills or MCP servers |
| `CLAUDE.md` | Applies | None is loaded, not even a managed one |

Remote managed settings and policy limits also do not reach a scan run by the action.

The sandbox has limits. A scan can spend the model credential, although it does not hold it. Content that the scan reads can still leave through a model request or through the review.

Because the repository's settings are ignored in the action, a deny rule kept there has no effect on the scan. To keep such a rule, pass it through the `claude_args` input, which adds arguments for Claude Code:

```yaml
with:
  claude_args: --disallowedTools "Read(./secrets/**)"
```

A `Read` rule does not stop every shell command, so Anthropic advises keeping secrets out of the repository.